Airwallex Developer is a connector listed in the Claude marketplace, where its tagline reads "Integrate with the Airwallex Platform using Claude". Technically it is a Model Context Protocol (MCP) server, and its full name is the Airwallex Developer MCP server. Its intended users are developers building integrations with Airwallex capabilities, and the listing offers an "Add to Claude" button for connecting it.